# Decision guide: letters, notices and holds in Claude for Legal

This guide matches a document to an agent in the `ip-legal` and `litigation-legal` plugins of Anthropic's Claude for Legal repository. The first question is whether the document has come in or is going out.

**If something has arrived**

- A demand letter goes to Demand Received Triage, `/litigation-legal:demand-received`, which covers options, a portfolio cross-check and a handoff.
- A new subpoena goes to Subpoena Triage, `/litigation-legal:subpoena-triage`, which classifies it, scopes it and plans compliance.
- A cease-and-desist letter (C&D) goes to the Cease & Desist Drafter, `/ip-legal:cease-desist`, which triages as well as drafts.
- A DMCA takedown goes to the DMCA Takedown agent, `/ip-legal:takedown`, which triages it and can draft a §512(g) counter-notice.

**If something is going out**

- For a demand, Demand Intake (`/litigation-legal:demand-intake`) gathers parties, facts, basis, leverage and privilege ahead of drafting. The Demand Letter Drafter (`/litigation-legal:demand-draft`) writes the letter with FRE 408 (Federal Rule of Evidence 408) awareness and a send gate.
- For a C&D, use `/ip-legal:cease-desist` again. Its work is calibrated to the user's enforcement posture.
- For a takedown, `/ip-legal:takedown` drafts it.
- For a legal hold, the Legal Hold agent (`/litigation-legal:legal-hold`) issues, refreshes, releases or reports on it.

**If the question is whether a trademark is clear**

Choose the Trademark Clearance Screener, `/ip-legal:clearance`. It provides first-pass clearance with a knockout check and confusion heuristics.

In every branch the result is a draft for attorney review, and it does not substitute for a lawyer.